Three helper methods in a moving company's Ruby quote tool exist only to clean up Claude's replies: one strips stray text, one parses JSON, one copies hash values into an object. The developer would like the object directly.

JSON outputs, part of structured outputs on the Claude API, provide that. The Claude Ruby SDK handles them through `client.messages.create`, with a model class as the format:

```ruby
client = Anthropic::Client.new

class MoveRequest < Anthropic::BaseModel
  required :from_city, String
  required :to_city, String
  required :has_piano, Anthropic::Boolean
end

message = client.messages.create(
  model: Anthropic::Model::CLAUDE_OPUS_5_6,
  max_tokens: 1024,
  messages: [{
    role: "user",
    content: "Extract the move details: Leeds to York, upright piano included."
  }],
  output_config: { format: MoveRequest }
)

puts message.parsed_output
```

The SDK derives a JSON schema from `MoveRequest` and transforms it. The parsed result lands in `message.parsed_output` as a typed Ruby object. A refusal or the token limit can end a response early, so the tool still checks the stop reason.